**`pip install -r requirements.txt` in the Excel demo agent**

`pip install -r requirements.txt` reinstalls the Python dependencies of the Excel demo agent, which lives in `excel-demo/agent` of the anthropics/claude-agent-sdk-demos repository. It is the second of two steps. The virtual environment in `.venv` is activated first, and the install command follows:

```bash
source .venv/bin/activate
pip install -r requirements.txt
```

The file `requirements.txt` sits in the agent folder and lists those dependencies.